**Reusing a CA on a Claude Enterprise MCP tunnel**

CA reuse applies to both options for bringing your own certificates to an MCP tunnel. With "Your own CA", use the `ca.crt` and `ca.key` that you already created for that option if the certificate authority is active on the tunnel and setup hasn't refused it, as when several clusters share it. Skip creating and adding a CA, and delete your working copy of `ca.key` afterward. With "Your own server certificate", use the `ca.crt` of an active CA made for that option, because a new CA occupies one of the tunnel's two places.